**Q: I assumed every tool argument gets Base64-encoded when an MCP client puts it in a header. Does that include ordinary text like a region name, or text with a space in the middle?**

Ordinary text stays readable. MCP SEP-2243 (created 2026-02-04) sends parameters marked with `x-mcp-header` in `Mcp-Param-{Name}` headers over Streamable HTTP, and plain ASCII strings go in unencoded, including strings whose only spaces are internal:

```
Mcp-Param-Region: us-west1
Mcp-Param-Region: us west 1
```

An empty string `""` still produces a header, with an empty value (`Mcp-Param-Name: `). Base64 wrapping is for unsafe values such as leading or trailing whitespace, control characters or non-ASCII text. SEP-2243 is a historical record of the design; the current MCP specification is authoritative.